# How hooks grew in Claude Code during July and August 2025

Hooks in Claude Code are commands that run when a particular event occurs in a session. Over a few weeks in summer 2025, Claude Code added events that trigger hooks, information that hooks receive, and fields that hooks can return.

**New events.** Version 1.0.48 (July 10, 2025) added the PreCompact hook. UserPromptSubmit followed in 1.0.54 (July 19, 2025), and SessionStart, meant for new session initialization, arrived in 1.0.62 (July 28, 2025).

**New inputs.** The 1.0.54 release also put the current working directory into hook inputs. Four days later, version 1.0.58 (July 23, 2025) gave hook commands an environment variable named `CLAUDE_PROJECT_DIR`.

**New outputs.** Version 1.0.59 (July 23, 2025) exposed PermissionDecision to hooks, with "ask" among the decisions covered. In that release UserPromptSubmit also gained support for `additionalContext` in advanced JSON output. Version 1.0.64 (July 30, 2025) then added a `systemMessage` field to hook JSON output for displaying warnings and context.

**An off switch.** The `disableAllHooks` setting shipped in version 1.0.68 (August 4, 2025).

Version 1.0.59 changed Claude Code's SDK as well. It added tool confirmation through the `canUseTool` callback and let SDK users specify env for the spawned process. An earlier release from the same day, 1.0.55, had given the SDK the ability to capture error logging. A developer studying how tool approval evolved will therefore find two separate items in 1.0.59: PermissionDecision for hook authors and `canUseTool` for SDK authors.